Between sets, people using a strength-training companion on Claude Sonnet 5.5 rest for about two minutes before logging their reps. Since every turn follows a wait, the developer plans to pay for hour-long storage of the workout history.

For waits this short, the 5-minute duration of prompt caching on the Claude API fits better. Prompt caching stores the repeated prompt prefix, and the 1-hour duration has a higher write price: $4 USD per million tokens against $2.50 USD on Claude Sonnet 5.5. When Anthropic inserted a 2-minute pause before every turn of its 20-issue triage job, the 5-minute setting cost 21% to 24% less than the 1-hour setting in every run. That is close to the roughly 20% gap that the write prices predict with no pauses at all. The result covers 2-minute pauses; longer breaks that outlast the entry are a separate calculation.